What Claude can reach in a customer messaging account is set by the user's authorization when the account is connected through the Sent connector. According to the connector's listing, access extends only to the Sent organization and the Sender Profile (an organization's profile in Sent) that the user authorizes. This applies to Sent, the Claude connector for SMS, WhatsApp and RCS messages.